A travel startup runs a booking chatbot whose backend calls the Claude API with an API key. A customer complains about an odd answer from last week, and the developer hopes to fetch the exchange through the company's existing audit integration.

That integration uses the Claude Compliance API, which will not supply the exchange. Prompt text and model responses from Claude API workloads authenticated with an API key fall outside its coverage. The same holds for prompts and responses from Claude Console. Its content endpoints serve Claude Enterprise data only, such as chats, files, projects and session transcripts.

One exception exists: a flagged message, which the Safety Cases API returns. Apart from that case, the chatbot's prompts and replies are absent from the Compliance API, so a team that wants to review past conversations needs its own application to log them.